The night before shipping, a release engineer notices that some method and type names in his team's Zoom integration were copied from notes written months ago. He wonders whether they can still be trusted.

The Rivet SDK 5-Minute Preflight Runbook, part of the partner-built Zoom plugin in Anthropic's `anthropics/knowledge-work-plugins` repository, addresses this for apps built with `@zoom/rivet`, the package used for server-side Node.js Zoom integrations. It warns that SDK and API names can drift by version, so a name that was right for one version may differ in another.

The runbook's remedy is to validate names against two references before release: the changelog and TypeDoc. For further checking, it lists official Rivet documentation at https://developers.zoom.us/docs/rivet/, https://developers.zoom.us/docs/rivet/javascript/ and https://zoom.github.io/rivet-javascript/.